A busy general counsel at a design studio wants an answer about a freelance illustrator the studio plans to engage and dreads a long back-and-forth of one question per message. Step 1, information gathering, of the worker-classification skill in Anthropic's employment-legal plugin tells Claude to ask all of its intake questions in a single block instead of dripping them out one at a time.

Claude is also told to explain briefly why it is asking. The skill's reasoning is that attorneys answer better when they understand what a question is testing. After sending the block, Claude waits for responses before proceeding. If the general counsel cannot say yet, for example, how the illustrator will be paid, Claude notes that question as a gap, because unanswered questions affect the analysis.